Deepak is writing a Linux service that handles a session's camera video, sound and shared content. Before designing his buffers he asks what form each stream takes when it reaches his code, and whether he needs to decompress anything.

In the Zoom Video SDK this media is called raw data, and the Zoom plugin's Linux Video SDK guide defines it as uncompressed, unprocessed media data. It comes in three kinds:

- Video is YUV420, also called I420, with separate Y, U and V planes.
- Audio is PCM 16-bit, that is, raw audio samples.
- Share data is YUV420, the same format as video.

Deepak therefore needs to handle two formats. One YUV420 code path suits both camera video and shared content, and a second path deals with the PCM 16-bit samples.